Details specific to the user's own codebase take priority over general programming concepts when Claude offers teaching notes under Anthropic's learning-output-style plugin. The notes, which the plugin calls educational insights, are aimed at the particular implementation choices made for that codebase, the patterns and conventions found in its code, and the trade-offs and design decisions involved.